A backend developer has finished his GPU lighting code, `glow.ts`, and needs it to appear behind the chat in the Claude Code Desktop app's Code tab. His Claude Code mod, a plugin with JavaScript hooks, needs two hooks for that. The first sets the theme at session start under a scene name he chooses. The second draws the backdrop. It runs for every mod's backdrop, so it passes on any that aren't his.

```javascript
on('session.start', async ($, e, next) => {
  await $.theme.set({ backdrop: { scene: 'glow' }, overrideColorScheme: 'dark' })
  return next(e)
})

on('ui.render', { component: 'Backdrop' }, async ($, e, next) => {
  if (e.props.plugin !== $.plugin.name || e.props.scene !== 'glow') return next(e)
  const { Shader, Svg } = $.ui.resolve(e)
  return Shader({
    module: './glow.ts',
    values: { warm },
    children: [Svg({ source: STILL, alt: 'A dark blue background' })],
  })
})
```

`STILL` holds SVG markup and `warm` is a number the mod keeps. `Shader` requires Claude Code v2.1.326 or later.